**"Engagement-Aware State" in the Zoom plugin**

"Engagement-Aware State" is a web example in the contact-center skill of the Zoom plugin, a partner-built Claude plugin in the anthropics/knowledge-work-plugins GitHub repository. Inside the plugin's folder, `partner-built/zoom-plugin`, its file is `skills/contact-center/web/examples/app-context-and-state.md`. The example is JavaScript for a Zoom Contact Center web app that holds separate state for every engagement, so each engagement ID gets its own notes and form draft. The store is declared in two lines:

```javascript
const stateByEngagement = new Map();
let currentEngagementId = "";
```